The treasurer of a neighborhood sports club needs a slide deck for the annual meeting. The numbers are in QuickBooks, the notes are in Google Drive, and she has no wish to spell out where to look for each piece.

Claude Duet takes larger jobs like this. You describe what you need, and it works out which of your apps to use and how much effort the job takes. Bigger results come back as files that you can review and edit, such as a research brief, a financial model, a slide deck, or a dashboard. Finished work appears in the **Make** tab, so that is where she would open the deck.

QuickBooks and Google Drive must first be connected in Claude. Claude Duet is a research preview that needs an invitation and a Pro, Max, or Ultra plan in the US, India, Indonesia, Brazil, or Japan.